**Is the Claude app installed in this Slack workspace?**

An empty suggestion list, or one showing only a person called Claude, tells a Slack user that the workspace lacks the Claude app. Setup then falls to the Claude admin, the person running the organization's claude.ai account. An entry carrying an app badge means the app is present, and several Claude apps in the list mean the admin should say which is right. To see the list, start typing `@Claude` in any channel. This is the first check when Claude Tag doesn't respond at all.